**A runbook that keeps falling behind the code**

Every time Nadia's team changes its build scripts, she re-uploads the deploy runbook that her agent uses, and it goes stale whenever she forgets.

A runbook like this belongs with the code, which makes it a case for repository skills in Claude Managed Agents (beta `managed-agents-2026-04-01`). Build and test conventions, review checklists and anything else a pull request should change together with the source fit the same pattern.

Nadia saves the runbook as `.claude/skills/deploy/SKILL.md` at the repository root, with `name` and `description` in its frontmatter, and mounts the repository as a `github_repository` resource on the session. The harness discovers the skill at session start from the checked-out branch, with no upload or version bookkeeping. Whoever clones the repository, human or agent, gets the same instructions. Discovery requires an Anthropic-hosted `anthropic_cloud` environment.